**The `message_delta` event and structured outputs**

The `message_delta` event carries the stop reason in a streamed Claude API response. For structured outputs, the feature that makes Claude's answer follow a schema, this is the event to inspect before the output is put to use. The check matters because a refusal or the token limit can end a response early, which can leave the streamed content short of what the schema describes.